**Look up or remove one target of a Claude Tag bundle**

*I have a target's ID. How do I fetch it and how do I delete it with the Anthropic Go SDK?*

Both operations are on the beta resource `client.Beta.Organization.ClaudeTag.Bundles.Targets`, and both take the `targetID` string after the context. `Get` sends GET to `/v1/organizations/claude_tag/bundles/{bundle_id}/targets/{target_id}` and gives you a `*anthropic.BetaClaudeTagBundleTargetUnion`. `Delete` sends DELETE to that same path and gives you a `*anthropic.BetaClaudeTagDeletedBundleTarget`.

```go
// getParams: anthropic.BetaOrganizationClaudeTagBundleTargetGetParams
target, err := client.Beta.Organization.ClaudeTag.Bundles.Targets.Get(ctx, targetID, getParams)

// delParams: anthropic.BetaOrganizationClaudeTagBundleTargetDeleteParams
deleted, err := client.Beta.Organization.ClaudeTag.Bundles.Targets.Delete(ctx, targetID, delParams)
```

Only the fetched type is a union by name; the deletion result has no `Union` suffix.